**Microsoft 365 connector for Claude for Government: the Entra step**

The Microsoft 365 connector lets Claude reach Microsoft 365 in Claude for Government, and its setup begins in Microsoft Entra, before anything is entered in the Claude for Government portal. An Entra administrator registers an application and approves that application's permissions. That person then sends two values, the tenant ID and the client ID, to the Claude for Government administrator who will configure the connector.